Consider an author who wrote two evaluations for a new Agent Skill (instructions for Claude stored in `SKILL.md`) and tried it only with Opus. That work falls short twice: one more evaluation is needed, and the Skill still has to be run with Haiku and with Sonnet. The bar being missed is the testing minimum in Anthropic's pre-sharing checklist, which calls for three or more evaluations together with tests on Haiku, Sonnet and Opus.